**Checking the Resource field before granting Anthropic access**

Before saving a grant to Anthropic's service account for Claude's customer-managed encryption keys (CMEK), an administrator should confirm that **Resource** in the Google Cloud console's **Grant access** dialog shows the individual Cloud KMS key. A key ring or project in that field is the wrong scope. Once the scope is right, two roles are assigned together: Cloud KMS CryptoKey Encrypter/Decrypter and Cloud KMS Viewer, whose IDs are `roles/cloudkms.cryptoKeyEncrypterDecrypter` and `roles/cloudkms.viewer`.